Teachers using a lesson plan generator wait 4 minutes for a full unit to stream in, skim it for two minutes, then ask for a revision. The revision repeats the same curriculum text, and `cache_control` is set, yet the full prompt is processed again. The developer expected five minutes of slack after the stream ended.

With prompt caching on the Claude API, the lifetime is measured from the start of the request that writes or reads the cache entry, not from the end of its response. Generation time counts against it. On the default 5-minute cache, a 4-minute stream leaves about 1 minute after completion for the next request with the same prefix to start, so a two-minute skim misses the window.

A 1-hour cache duration, available at additional cost, covers gaps that are too long for 5 minutes.